Onboarding notes for a language-flashcard startup have to cover a Mac user, a Go developer, a Windows contractor and a Linux server. All four need the command-line tool that runs the worker for Claude Managed Agents self-hosted sandboxes (beta) and creates sessions.

That tool is the `ant` CLI, and any one of these installs it:

```bash
# macOS, Linux, WSL
curl -fsSL https://platform.claude.com/install/ant.sh | sh

# macOS
brew install anthropics/tap/ant

# from source
go install github.com/anthropics/anthropic-cli/v2/cmd/ant@latest
```

The source route requires Go 1.26.11 or later and puts the binary in `$(go env GOPATH)/bin`, which has to be on `PATH`:

```bash
export PATH="$PATH:$(go env GOPATH)/bin"
```

The contractor can use the curl command inside Windows Subsystem for Linux (WSL). After signing in there, she should run her code in WSL too, so that it finds the sign-in. Everyone confirms the result with `ant --version`.